Before Monday's sprint, the tech lead for a municipal bus-schedule assistant wants a go/no-go list, so that nobody discovers a missing piece halfway through the first request. The team will call Claude Models on Google Cloud (Anthropic managed), Anthropic's Claude API accessed through a Google Cloud project.

Five items belong on that list. The Google Cloud project needs an active subscription and an Anthropic organization whose setup has been completed. Whichever identity makes the calls, a person's Google account or a service account, needs the IAM role `roles/claude.user` granted on the project. That same identity needs Application Default Credentials as its Google credentials. The code needs two identifiers: the project ID and the workspace ID, which begins with `wrkspc_` and appears in the Claude Console under **Settings > Workspaces**. Finally, anyone developing locally needs the gcloud CLI installed.